**Q: Console customer. Want daily Claude Code numbers per developer in a script, not a web page. What do I call?**

Use the Claude Code Analytics API, authenticated with an Admin API key. It gives API customers on the Claude Console programmatic access to daily per-user Claude Code metrics, as an alternative to browsing the dashboard at platform.claude.com/claude-code.

Watch the similar names. The Claude Enterprise Analytics API is a separate API for organizations on the Enterprise plan, and it uses a key with the `read:analytics` scope. For Console usage, the pairing you want is the Claude Code Analytics API plus an Admin API key. If it returns no records, the **Allow Claude Code metrics logging** setting may be off.